**`com.anthropic.models.beta.vaults` and its `credentials` subpackage**

`com.anthropic.models.beta.vaults` contains `VaultCreateParams`, the Anthropic Java SDK class for creating a Claude Managed Agents vault (beta), which holds MCP server credentials. The parameter classes for the credentials themselves are one level deeper, in `com.anthropic.models.beta.vaults.credentials`. That subpackage has `CredentialCreateParams`, `CredentialUpdateParams` and the classes whose names start with `BetaManagedAgentsMcpOAuth`.

```java
import com.anthropic.models.beta.vaults.VaultCreateParams;
import com.anthropic.models.beta.vaults.credentials.BetaManagedAgentsMcpOAuthCreateParams;
import com.anthropic.models.beta.vaults.credentials.CredentialCreateParams;
import com.anthropic.models.beta.vaults.credentials.CredentialUpdateParams;
```